An agency that maintains themes for two hundred online storefronts kicks off a weekly refresh, with one agent session per theme repository. Its Git host is a small machine, and the operator wants fewer simultaneous clones and pushes arriving from the agents.

The setting for this on a self-hosted Claude Managed Agents server is `git.max_concurrent_transfers`, with the environment variable `CMA_GIT__MAX_CONCURRENT_TRANSFERS`. It is the most Git requests that one server carries at once. The default is `32`, and the minimum is `1`.

The operator could lower it to `8` in the YAML settings file and restart. The number applies to one server, so an agency that runs several servers should account for each of them when sizing the load on its Git host. The setting counts requests rather than bytes; data volume is governed by `git.max_push_bytes` for one push and `git.max_session_transfer_bytes` for one session.